**Q: How can I tell who asked for a spend limit increase in the Claude API, and who signed off on it? Is it always a person?**

Two separate types hold that information, and each can be a user or a scoped API key. `SpendLimitIncreaseRequestActor` records who submitted the spend limit increase request. `SpendLimitIncreaseRequestResolvedBy` records who approved or denied it. Both are unions of the same two variants:

```
SpendLimitIncreaseRequestActor = SpendLimitUserActor or SpendLimitScopedAPIKeyActor
SpendLimitIncreaseRequestResolvedBy = SpendLimitUserActor or SpendLimitScopedAPIKeyActor
```

In the Claude API's `IncreaseRequestApproveResponse` object, the submitter is in the `actor` field and the approver or denier is in the `resolved_by` field. Code that reads `resolved_by` has to allow for `null` as well as the two variants.